**Q: Just `helm uninstall` to retire the old beta MCP tunnel?**

Not on its own. Scale the deployment to zero, wait for the gateway pods to be deleted, and uninstall only when that wait succeeds. For a Claude Enterprise tunnel marked "This is a beta tunnel", once the old connectors are removed, run:

```bash
kubectl -n mcp-tunnel scale deployment/mcp-tunnel --replicas=0
kubectl -n mcp-tunnel wait --for=delete pod --timeout=330s \
  -l app.kubernetes.io/instance=mcp-tunnel,app.kubernetes.io/component=gateway &&
  helm uninstall mcp-tunnel -n mcp-tunnel
```

Should the wait time out, run `kubectl -n mcp-tunnel get pods` and look for a stuck pod before trying the commands again. Use the old install's own name (`mcp-tunnel` by default), never `mcp-tunnel-3`, which refers to the new install. Do this for each old install. On Argo CD or `kubectl apply`, leave out `helm uninstall` and the `&&` before it.